# Interface spec: a live status panel for a Claude Fable 5.1 agent

**Problem.** Users watch a blank screen while the agent makes a long series of tool calls on the Claude API. The panel should show what the agent is doing and give users two controls. All three features below entered beta on September 1, 2026.

**Status lines.** Claude Fable 5.1, Claude Mythos 5.1, and Claude Fable 5 write short progress updates between tool calls. Setting `thinking.display` to `"updates"`, the third value that the field accepts, returns those updates as text. The reasoning still comes back with an empty `thinking` field, the same as under `"omitted"`. At most one `thinking` block precedes a tool call, so the panel needs one line per call and must tolerate calls with none. Header: `thinking-display-updates-2026-08-18`.

**"Just this once" box.** A note typed here applies to the current turn only. The backend sends it as a turn-scoped system message, which is a mid-conversation `role: "system"` message with `clear_at: "next_user_message"`. After its turn, the message stays in the history and costs no tokens. Repeated notes don't accumulate, and the prompt cache and later thinking blocks remain valid. Header: `mid-conversation-system-clear-at-2026-08-21`.

**Effort control.** Moving this control appends a `role: "system"` message carrying `output_config.effort` to `messages`. The new effort governs later turns, and the prompt cache survives. Header: `mid-conversation-output-config-2026-07-01`. The control is shown only for Claude Fable 5.1, Claude Mythos 5.1, and Claude Opus 5, the models named at release. Google Cloud gained the same beta for those models on September 3, 2026.

**Labels.** The two controls differ in duration, and the interface should say so: the note lasts one turn, whereas the effort setting carries forward.